**Commercial and consumer products in Anthropic's Privacy Center**

Anthropic's Privacy Center sorts its products into two groups, and the group determines which guidance answers a question about data.

The first group is the commercial products. Claude for Work and the Anthropic API are the examples Anthropic gives of this category.

The second group is the consumer products: Claude Free, Claude Pro and Claude Max. Claude Code belongs under the consumer guidance as well when it is used by an account on one of those three plans. In that case the plan behind the account is what places the usage in the consumer group.

This split shapes how individual help articles should be read. The article titled "Can you delete data that I sent via API?" is written for commercial products such as Claude for Work and the Anthropic API. It does not speak for Claude Free, Pro or Max, or for Claude Code sessions run from accounts on those plans. Anthropic sends those users to separate guidance.

One person can fall on both sides. Someone who calls the Anthropic API at work and also keeps a personal Claude Pro subscription reads the commercial article for the API traffic and the consumer guidance for the subscription. If that person runs Claude Code from the Pro account, the consumer guidance is again the one that applies.